**Q: What granular scopes cover basic message handling in Zoom Team Chat, and do forwarded messages need something extra?**

Forwarded messages need nothing extra: getting a message and getting a forwarded message both use `team_chat:read:user_message`. The Zoom plugin in Anthropic's knowledge-work-plugins repository lists these granular OAuth scopes for the core message endpoints:

| Endpoint | Scope |
|---|---|
| Send a chat message | `team_chat:write:user_message` |
| Get a message, or a forwarded message | `team_chat:read:user_message` |
| Update a message | `team_chat:update:user_message` |
| Delete a message | `team_chat:delete:user_message` |
| List user's chat messages | `team_chat:read:list_user_messages` |

An `:admin` variant exists for each one, for example `team_chat:read:list_user_messages:admin`. Listing a user's messages has its own read scope, separate from the one for fetching a single message.